**First steps for AWS and for zero data retention**

A team running on Claude Platform on AWS, or on another cloud platform, and offering Enterprise Frontier Safeguards (EFS) should begin with the requirements for promptable and non-promptable offerings to learn which customers need eligibility. A team offering zero data retention (ZDR) on certain models should put the question of how the eligibility check applies to its account team. These are the routes when the product itself determines what Claude can be used for, which is the case Claude Platform calls a non-promptable offering.